A sandbox policy cannot restrict traffic that runs on Anthropic's side, which is where `web_fetch`, `web_search` and MCP servers operate. For that reason the openshell-policy quickstart (anthropics/claude-quickstarts) has you disable the two web tools and attach no MCP servers. Its dispatcher enforces this per session, inspecting the resolved agent along with any overrides and refusing the session when one of these is enabled. An operator willing to leave open a route that the signed access ceiling does not cover can allow them with `profiles.<name>.outside_routes: true`.